**Our UI has a "thinking on/off" switch. What should it send to Opus 5.6?**

*We expose a toggle to users. For "off" I planned `disabled`, or failing that a minimal budget.*

Both plans end in a 400. Claude Opus 5.6, Claude Opus 5.5 and Claude Sonnet 5.6 always think: the Messages API rejects `{"type": "disabled"}` at every effort level on them, and it rejects a thinking budget as well. Only two request shapes remain, and they are equivalent: leave out `thinking`, or send this:

```json
"thinking": {"type": "adaptive"}
```

An off position can't exist for these three models. What your users can adjust is thinking depth, through `output_config.effort`, which defaults to `medium` on all three.